A robotics startup is days from a demo. Dmitri wants to keep seeing what Claude's sign-off check would decide, but he can't have it holding up merges.

Claude Approvals, the GitHub check that reports who still has to approve, has an observe mode for this: the check shows what the policy would decide, and Claude doesn't approve. First, Dmitri stops requiring **Claude Approvals** on branches other than the default branch. Then he puts this line in every policy file in the repository, such as `.claude/approvals.yml`:

```yaml
mode: observe
```

If there is an organization policy, he also excludes the repository by adding `"!org:<repository>/**"` to the `paths` of every organization rule, in the policy's config repository.

The check then normally stops blocking. Classifiers that the policy names, such as `claude/code_review`, still run and are still billed.